The Observability Agent is recipe 02 among the Claude Agent SDK recipes in Anthropic's claude-cookbooks GitHub repository. Its architecture puts the agent in the middle. The user talks to the agent, and the agent has two outgoing connections: one to a GitHub MCP Server and one to a group of tools. The Mermaid diagram in `claude_agent_sdk/observability_agent/architecture_diagram.md` draws these links as follows:

```
User[User] --> Agent[Observability Agent]
Agent --> GitHub[GitHub MCP Server]

Agent --> Tools[Tools]
```